**Q: I'm dumping Zoom SDK video frames to disk on Linux. I assumed the three colour buffers are all width × height. Correct?**

Only the Y plane is that size. The Raw Recording guide in the Zoom plugin (partner-built, in Anthropic's knowledge-work-plugins repository) says frames arrive as I420, or YUV 4:2:0, in contiguous planar form. You subclass `IZoomSDKRendererDelegate`, override `onRawDataFrameReceived(YUVRawDataI420 *data)`, and read the dimensions from `GetStreamWidth()` and `GetStreamHeight()`. Write the Y plane first at width × height bytes, then U and V at (width/2) × (height/2) bytes each:

```cpp
class VideoRawDataDelegate : public IZoomSDKRendererDelegate {
public:
    void onRawDataFrameReceived(YUVRawDataI420 *data) override {
        int width = data->GetStreamWidth();
        int height = data->GetStreamHeight();

        yuvFile.write(data->GetYBuffer(), width * height);
        yuvFile.write(data->GetUBuffer(), (width/2) * (height/2));
        yuvFile.write(data->GetVBuffer(), (width/2) * (height/2));
    }
};
```